`channel.settings`, in the object that the Python SDK returns from a Slack channel update, holds the Claude Tag settings that the channel stores. Settings inherited from the workspace or from the organization's Slack defaults are not included. This applies to the Claude Tag API, which configures Claude in Slack and is in beta for Claude Enterprise organizations only.

```python
client = anthropic.Anthropic()

channel = client.beta.organization.claude_tag.slack_channels.update(
    "slch_011CZkZmRt4vNq8sHbYw2KdX",
    settings={"enabled": False},
)

print(channel.settings.enabled)
```